**Apply**, **View** and **Finish setup** are Verification Portal labels that matter when getting the beta Enterprise Frontier Safeguards (EFS) for Claude Models on Google Cloud (Anthropic managed). **Apply** on the **Enterprise Frontier Safeguards** card sends the company to apply for EFS. **View** indicates that an application already exists. **Finish setup**, if the application's page shows it, leads to the terms; if it's absent, wait for the decision. For a portal that won't open, or missing access that none of these cases explains, ask the Anthropic account team or contact support.